The word "simultaneously" in a user message is a simple form of user message prompting for parallel tool use in the Claude API. Phrasing the tasks as happening together makes Claude more likely to put several tool calls in one response, though it encourages rather than guarantees that result.

```text
Instead of:
"What's the weather in Paris? Also check London."

Use:
"Check the weather in Paris and London simultaneously."
```